Eighteen European countries and thousands of bookable holiday properties make up the reach claimed for one holiday home search plugin in the Claude marketplace. The claim comes from the listing for Novasol, which says a user can search all of these properties from inside a conversation with Claude.